**Setting `timeout` for the hill-climbing runner**

`timeout` on a background `Bash` call is the time limit for the command. Left unset, the command may be stopped after 30 minutes. In `/claude-api hillclimb`, where an eval of a Claude-powered app can run for hours, the value should be large enough to cover the whole run and is normally no higher than 7200000 ms. A runner stopped at its limit loses no finished work: resume is idempotent, so launching the same command again continues the run.